# Comparing the Four Formula Families in the comps-analysis Skill

Anthropic's financial-services repository includes a comps-analysis skill whose formula reference sorts the essential Excel formulas for a comparable company analysis into four families, each with a different job.

**Statistical functions** summarize a column of peer companies. `=AVERAGE(range)` gives the simple mean and `=MEDIAN(range)` the middle value. `=QUARTILE(range, 1)` returns the 25th percentile, while `=QUARTILE(range, 3)` returns the 75th. `=MAX(range)` and `=MIN(range)` find the largest and smallest values, and `=STDEV.P(range)` computes standard deviation.

**Financial calculations** relate cells to one another. A margin is a plain ratio like `=B7/C7`. For a conditional calculation the pattern is `=IF(B7>0, C7/B7, "N/A")`, and division by zero is handled with `=IFERROR(C7/D7, 0)`.

**Cross-sheet references** fetch values stored elsewhere. `='Sheet1'!B7` points at a cell on another sheet, and `=VLOOKUP(A7, Table1, 2)` looks a value up in a data table. INDEX combined with MATCH, written in the reference as `=INDEX(MATCH())`, is the advanced lookup.

**Formatting formulas** govern how a value is displayed. `=TEXT(B7, "0.0%")` formats it as a percentage, and `=TEXT(C7, "#,##0")` adds a thousands separator.

Presentation is also the subject of the skill's optional formatting checklist, which can be adapted to user preferences. That checklist wants numbers shown with proper decimal precision and thousands separators, and every metric center-aligned. It also asks for a borderless, minimal sheet with columns of even width and rows of consistent height, typically 20-25pt for data rows.